**I saw something called Opsera DevSecOps while browsing Claude plugins. What is it for?**

Opsera DevSecOps is a plugin listed in the Claude plugin marketplace on claude.com. Its listing describes it as an AI-powered DevSecOps agent, DevSecOps being the practice of building security work into software development and operations. The agent analyzes a codebase for three kinds of problems: security vulnerabilities, architectural risks and compliance gaps. In the listing's short summary, the plugin offers "AI-powered architecture analysis, security scanning, compliance auditing, and SQL security for your codebase." Those four areas correspond to the plugin's four analysis tools, and a pre-commit security gate comes with them.